**OpenSSH host key checking in Claude Desktop**

OpenSSH's own host key checking decides whether a host is accepted when Claude Desktop connects an SSH remote session through the device's OpenSSH client. The check looks at whether the host's key is on record and whether it matches. Administrators should prepare for it by distributing their host keys, or a host certificate authority, to devices, so that every host's key is on record before users connect. The app's built-in SSH client follows separate rules.